`has_more` and `next_page` are the pagination fields of the legacy Usage and Cost API for Claude Console organizations, used by both `/v1/organizations/usage_report/messages` and `/v1/organizations/cost_report`. When `has_more` is `true`, send the request again with the `next_page` value in the `page` query parameter. Stop once `has_more` is `false`. This cURL call fetches a follow-up page after a response returned `"next_page": "page_xyz..."`:

```bash
curl "https://api.anthropic.com/v1/organizations/usage_report/messages?\
starting_at=2025-01-01T00:00:00Z&\
ending_at=2025-01-31T00:00:00Z&\
limit=7&\
page=page_xyz..." \
  -H "anthropic-version: 2026-10-21" \
  -H "x-api-key: $ANTHROPIC_ADMIN_KEY"
```